A developer running a parallel literature-search tool for a university lab sees two different durations for the same run, both under the same field name. She needs to know which one drives the running-time charge.

A Claude Managed Agents session (beta on the Claude API and Claude Platform on AWS) has `active_seconds` in two objects. In `usage`, it is the cumulative time during which at least one thread was running, and overlapping activity from concurrent threads counts once. The session's runtime cost is priced on this duration. In `stats`, `active_seconds` adds up each thread's own active time.

Suppose two threads run simultaneously for the same 60 seconds and nothing else is active. Then `usage.active_seconds` reflects 60, while `stats.active_seconds` reflects 120. For explaining runtime cost the lab should read the `usage` figure; the `stats` figure describes summed per-thread activity.